Downtime cost per hour, in the Claude for Manufacturing `onboarding` skill, "is asked, never derived." The skill explains that deriving it from labor and burden rates understates it, since that omits lost contribution and the cost of the missed commitment. The plant's own figure is also the one it will defend in a production meeting. With the value in place, the morning report prices a stoppage in dollars rather than minutes. If the plant has no figure, Claude records a placeholder and adds a row to the gaps list of missing items.